**Q: My calls to Claude on Google Cloud come back with a 403. What controls access there?**

On Claude Models on Google Cloud (Anthropic managed), access control is handled by Google Cloud IAM (Identity and Access Management). Every API route needs one permission from the `claude.googleapis.com` service. When the caller doesn't hold the permission for the route it is calling, Google Cloud returns an HTTP 403 error.

To track down a missing permission, find the one that matches your route and check whether the caller has it. For example, `POST /v1/messages` needs `messages.create`, so a caller without `messages.create` receives a 403 when it tries to send a message. The predefined roles `roles/claude.user` and `roles/claude.admin` both include that permission, while `roles/claude.viewer` does not.